On an interactive fiction site, readers write long stories with Claude, and the server keeps the conversation between turns. One reader's turn comes back with `stop_reason: "refusal"`, and the developer's loop is about to append the next message as usual.

With message threads, a beta feature of the Claude Messages API sent with the header `message-threads-2026-08-12`, a refused response should not be continued from. A thread is append-only, so the turn that caused the refusal can't be edited in place. The loop should instead take its own copy of the story, drop or reword the turn that led to the refusal, and send the result with `system` and `tools` in a new request with `"thread": {"type": "create"}`. Developers who use the SDK's thread helper get this behavior already: the helper starts the new thread after a refusal.